A wedding-planning app shows three toggles for how its assistant works with other agents. The developer assumed that any toggle left out of the request counts as off, and built the settings screen that way.

That assumption holds for only one of the three. In a `multiagent_20261001` config on a Claude Managed Agents agent (beta, header `managed-agents-2026-04-01`), `workflows` and `subagents` are enabled by default, while `advisor` is disabled by default. These two blocks therefore mean the same thing:

```json
"multiagent": { "type": "multiagent_20261001" }
```

```json
"multiagent": {
  "type": "multiagent_20261001",
  "workflows": { "type": "enabled" },
  "subagents": { "type": "enabled" },
  "advisor": { "type": "disabled" }
}
```

To turn `workflows` or `subagents` off, the app must send `{"type": "disabled"}` explicitly. Turning `advisor` on takes more than the type, because an enabled `advisor` requires a `model`, so that toggle needs a model choice next to it.